**A block rule that stops blocking**

A furniture retailer lets agents call its internal discount service. The service inspects the token that each agent presents and turns away certain agents by matching the token's `sub` claim. A claim is one field inside the token.

The retailer is upgrading self-hosted Claude Managed Agents from 0.17.0 to 0.20.0 and hasn't listed the discount service as affected, since it lives in another team's repository.

It is affected. For upgrades from 0.17.0 or earlier, any service that verifies agent tokens needs its rules updated for the new claims. If the rules stay unchanged, a deny rule on `sub` lets tokens through, so agents that the discount service used to refuse would be accepted. The retailer adds the rule update to its upgrade plan and involves the team that owns the service.